**How to score your own retriever with `evaluate_retrieval`**

The Claude Cookbook RAG (retrieval augmented generation) guide includes a Python function that grades any retriever, the code that fetches chunks for a question, against a labeled dataset.

1. **Match the calling convention.** The signature is `evaluate_retrieval(retrieval_function, evaluation_data, db)`. Your function receives a question and the database and must return two values. The chunks come first, and the second value is discarded.

2. **Put a link in each chunk's metadata.** Chunks are compared with ground truth by link:

```python
retrieved_chunks, _ = retrieval_function(item["question"], db)
retrieved_links = [
    chunk["metadata"].get("chunk_link", chunk["metadata"].get("url", ""))
    for chunk in retrieved_chunks
]
```

`chunk_link` is preferred, and `url` is the substitute. A chunk with neither key gets an empty string.

3. **Label the dataset with identical links.** Each item needs `question` and `correct_chunks`. The function builds `correct_links = set(item["correct_chunks"])` and counts hits with `len(set(retrieved_links) & correct_links)`, so the strings must be equal to match.

4. **Run it and unpack seven values.** Here `retrieve_base` is the guide's basic retriever:

```python
avg_precision, avg_recall, avg_mrr, f1, precisions, recalls, mrrs = evaluate_retrieval(
    retrieve_base, eval_data, db
)
```

The first four are summary scores, with MRR standing for Mean Reciprocal Rank. The last three are per-query lists.

5. **Check for dropped questions.** An exception from the retriever is logged, and that question is excluded from the averages. Compare `len(precisions)` with `len(eval_data)` to detect this.

6. **Swap the first argument** to grade another retrieval method with the same code.